**I'm setting up open-ended test questions for Claude that people on my team will score. How should I lay out the data and the prompt?**

The human-grading example in the Claude Cookbook recipe "Building evals" (March 3, 2024) uses a Python list of dictionaries, each with a `question` key and a `golden_answer` key. The golden answer tells the human grader what to look for. A template function builds the prompt:

```python
def build_input_prompt(question):
    user_content = f"""Please answer the following question:
<question>{question}</question>"""
    messages = [{"role": "user", "content": user_content}]
    return messages

eval = [
    {
        "question": "Who won the super bowl in 2024 and who did they beat?",
        "golden_answer": "A correct answer states that the Kansas City Chiefs defeated the San Francisco 49ers.",
    },
]
```

The template places "Please answer the following question:" and the question, wrapped in `<question></question>` tags, into a single user message. That list is what goes to `client.messages.create` as `messages` in the Anthropic Python SDK.